When Helm rejects an upgrade of self-hosted Claude Managed Agents on Kubernetes, check which release you started from. A deployment leaving 0.14.0 or earlier has to state an egress mode in each of its sandbox values files, using `egress.mode`. One leaving 0.15.0 or earlier that uses the `gateway` mode has to name its server's Services in the sandbox values file. Whatever the egress mode, anything from 0.15.0 or earlier also needs one entry in the server values file: `earlierNames`.